A developer at a semiconductor design house has finished a server that rejects certain uploads on claude.ai. For the internal launch note, she drafts the line "restricted files can no longer reach Claude."

That line overstates what the feature does. A file check, the Inference hooks beta for Claude Enterprise organizations, lets an AI security server allow or deny some uploads on claude.ai. It is not a hard boundary. It doesn't cover every Claude product or every way that content reaches Claude, and a member who sets out to get around the check can do so. Pasted text, for instance, gets no file check.

An accurate note says that covered uploads in chats and projects are screened before they're stored, and it names the gaps. She should also keep **Check prompts and tool calls** on, because only a prompt check can see text sent with a message.